**I'm building a small dashboard in Rust and want two views, one with daily activity summaries for our organization and one with activity by user. Is that one call or two in Anthropic's SDK?**

Two calls, both under `client.organization().analytics()` in the Anthropic Rust SDK. The summary view comes from `summaries().list(SummaryListParams)`, which calls `GET /v1/organizations/analytics/summaries` and returns `Page<AnalyticsSingleDayActivitySummary>`. The user view comes from `users().list(UserListParams)`, which calls `GET /v1/organizations/analytics/users` and returns `Page<AnalyticsUserActivity>`.

```rust
// summary_params: SummaryListParams
client.organization().analytics().summaries().list(summary_params).await

// user_params: UserListParams
client.organization().analytics().users().list(user_params).await
```

Take care not to confuse the second call with `client.organization().users().list(...)`, which calls `GET /v1/organizations/users` and returns `Page<OrganizationUser>` instead of activity records.